An admin panel for a knitting pattern marketplace needs an on/off switch for a tool mode of its nightly tagging agent. The developer has wired "off" to an empty value, and flipping the switch returns an error.

The setting is `async_tools` on a scheduled deployment, the beta Claude Managed Agents feature that starts sessions on a cron schedule. Java and PHP call it `asyncTools`, while C# and Go call it `AsyncTools`. It is set on create or update, and both states are explicit objects. `{"type": "enabled"}` runs the deployment's sessions with async tools, and `{"type": "disabled"}` turns them off. A request that sends `null` gets a 400 error. In Python, "off" looks like this:

```python
client.beta.deployments.update(
    deployment.id,
    async_tools={"type": "disabled"},
)
```

The "on" position deserves a warning label, since async tools can add runtime and token costs to each run. A change applies from the next run.